**Q: What's the "joint audit" in the Claude Code Migration Kit?**

It is the check that runs once every site has a row in the gap inventory. Adversarial agents read the inventory and the rulebook together and hunt for contradictions, such as a row the rules would translate wrong or a rule that no row exercises. Each conflict must name the rule, the row and the concrete translation that goes wrong; the prompt allows "no contradiction without an example." Conflicts are written into the file with a proposed fix. Confirmed fixes are applied on the inventory side, while rulebook changes are only queued for the human and are not applied by Claude.